**`--force-recreate` for a Claude Enterprise MCP tunnel on Docker Compose**

`docker compose up -d --force-recreate mcp-proxy tunnel-client` creates the proxy and tunnel client containers of a Claude Enterprise MCP tunnel again, together. It runs after the edits in `config/` are made and `tunnel-client` is stopped. Both containers are named because a restart of the proxy alone can cut open calls. Run the full command in the install's deployment directory:

```bash
docker compose stop tunnel-client &&
  docker compose up -d --force-recreate mcp-proxy tunnel-client &&
  sleep 5 && docker compose logs mcp-proxy
```